A research nurse has been handed one part of a Phase 3 protocol to draft: how the team protects what it learns about the people who enroll. He is unsure how wide to make it.

Section 10.1.3, Confidentiality and Privacy, of the FDA clinical protocol template sets the scope. The template is an asset of the clinical-trial-protocol skill in Anthropic's anthropics/healthcare repository. Section 10.1.3 describes protections for the confidentiality of participant data, "including, but not limited to forms, records and samples," and protections for participant privacy.

Its instructions tell the writer to include four things: procedures for maintaining participant confidentiality, privacy protections, any special data security requirements, and record retention per the sponsor's requirements. The nurse uses these four as an outline, and for the last one he looks up how long the sponsor requires records to be retained.